Luca handles releases for a small team that is adapting the copilot-kit-ag-ui finance assistant from Anthropic's claude-quickstarts repository. He has pointed the web app at a different server address and wants proof that the compiled files contain it.

The address comes from the `VITE_COPILOT_RUNTIME_URL` variable, which is baked into the web app at build time. The value therefore has to be present when the build command runs. The demo's `verify` skill, its Claude Code instructions for checking changes, gives a two-step check. First, build with the variable set, replacing the dots with the URL:

```sh
VITE_COPILOT_RUNTIME_URL=... npm run build
```

Second, grep the `web/dist/assets` directory for that URL. A match confirms the build-time baking, since the address Luca supplied now sits inside the built assets themselves.